Nadia leads a mobile team and wants one glanceable dashboard in Claude Code: where she is working on top, and how much she has used underneath.

The multi-line example for the Claude Code status line has that layout. The status line is a bar that runs a script, passes it JSON session data on stdin and shows what it prints. Row one holds the model name in cyan, the directory name and the git branch. Row two holds a color-coded progress bar of context usage, the percentage, the estimated session cost in yellow and the duration.

The Python version ends with these two statements, one per row. The capitalized names are ANSI color codes, and the other variables are values computed earlier from the JSON and from git:

```python
print(f"{CYAN}[{model}]{RESET} 📁 {directory}{branch}")
print(f"{bar_color}{bar}{RESET} {pct}% | {YELLOW}${cost:.2f}{RESET} | ⏱️ {mins}m {secs}s")
```

Bash and Node.js versions produce the same two rows.